**Q: Is there anything for Claude Code that stops before something like `rm -rf` and shows me the damage first?**

Look at `blast-radius`, one of Anthropic's sample mods. A mod is a Claude Code plugin whose JavaScript or TypeScript handlers can step into events such as tool calls. `blast-radius` holds a risky shell command, such as `rm -rf` or a force push, and shows what the command would change. You then choose with buttons whether to proceed or cancel.

It lives in `claude-code/mods/blast-radius` in the `anthropics/claude-code-playground` repository on GitHub. Like the other samples, it's a complete plugin with a README on how it was built, it's shared as is without support, and it runs with your permissions.